You find a creation event for a project but no deletion event, and the Claude Compliance API answers 404 for its ID. The project may still have been deleted, because removals made by the organization's retention policy are not recorded as a deletion activity. Comparing the ID with recent events remains the right first step, as the Activity Feed keeps a project's lifecycle events after the project disappears. The two activity types to look for are `claude_project_created` and `claude_project_deleted`.